**Three timings from one multi-call task**

An eval task in a Claude API app makes several calls, one of which fails and is retried. If users wait for completion, the number to keep is the full task duration in seconds. If they wait for the first token, it is the first call's figure. The failed attempt and the pause before the retry need their own record when retries may explain the slowest tasks, because the hill-climb's runner scaffold leaves them out. The chosen timing goes in the row's `latency_s`.